A technical writer named Oskar is editing a guide to Model Context Protocol (MCP) tooling. One paragraph capitalizes the word "registry" and the next does not, so he prepares a find-and-replace to make them match.

That edit would change the meaning, because the two spellings name different things. The "Official MCP Registry", also called "The MCP Registry", is one specific service: the one that lives at `https://registry.modelcontextprotocol.io`, currently in preview. An "MCP registry" with a lowercase "registry" is a third-party service that provides an MCP Registry API, meaning an API that implements the OpenAPI spec defined by the MCP Registry.

Oskar should check each sentence by hand. Where it refers to the service at `registry.modelcontextprotocol.io`, he writes "Official MCP Registry" or "The MCP Registry". Where it describes another company's compatible service, he writes "MCP registry".